**Handover letter: the job-posting assistant**

Dear Priya,

You are inheriting an assistant that drafts job postings with Claude Opus 5.6 on the Claude API. Here is why its system prompt looks as it does.

Job boards reject text over their character caps, and Claude Opus 5.6 can run slightly past a limit. Since ours are strict, we use Anthropic's sample text, which is meant only for strict limits:

```text
When you're given a maximum word or character count, by the user or in these instructions, aim for about 70% of it, because your replies come out longer than you estimate. When you edit the user's own text or write a piece for a form or application, stay just under the limit instead. A limit given with one request covers only that reply, and one set for the whole conversation holds for later replies until the user asks for something longer. Go over a limit rather than leave out safety information.
```

Anthropic's testing saw nearly all replies fit, most about 20 percent below the cap. Safety information can still push a reply over, so keep our length check.

Notice the second sentence. When a recruiter pastes her own draft to trim, the model should land just below the limit, not at 70%. A cap that she states once applies to one reply, and a cap for the whole conversation lasts until she asks for more.

We deleted an old rule that sacrificed grammar for brevity, because postings were hard to follow. Claude Opus 5.6 wrote more naturally without such rules in Anthropic's testing.

One line fixes lists that broke when a quote under a bullet was left unindented, a fault most common in messages written through a tool. It stopped the splitting in Anthropic's testing:

```text
When a quote or code block belongs to a bullet, indent it under that bullet so the list stays one list.
```

Regards,
Dan